**Running a tool on an MCP server from Python**

Once Claude requests a tool, the application has to send that tool's name and input parameters to the MCP server. With the MCP Python SDK, the client session handles the communication details, so a wrapper class only forwards a name string and an input dictionary and awaits the result. In the Claude Academy course "Claude with Amazon Bedrock", the wrapper method doing this is `call_tool`:

```python
async def call_tool(
    self, tool_name: str, tool_input: dict
) -> types.CallToolResult | None:
    return await self.session().call_tool(tool_name, tool_input)
```